**How do I update a skill with the beta Rust client?**

*I created a skill through `client.beta().skills()` and expected an `update` next to `create`, like most resources have. Am I missing an import?*

No import is missing, since `client.beta().skills()` in the Anthropic Rust SDK has no update method. It offers four:

- `create(SkillCreateParams)` sends `POST /v1/skills` and returns `BetaSkill`.
- `retrieve(SkillRetrieveParams)` sends `GET /v1/skills/{skill_id}` and also returns `BetaSkill`.
- `list(SkillListParams)` sends `GET /v1/skills` and returns `Page<BetaSkill>`.
- `delete(SkillDeleteParams)` sends `DELETE /v1/skills/{skill_id}` and returns `BetaDeletedSkill`.

Versions of a skill are handled by a separate nested client, `client.beta().skills().versions()`, which has its own `create` method.